A technical writer at a logistics firm is studying how other teams document small demos. She wants to know what outline Anthropic's developer relations staff follow when they publish an example.

The answer is in claude-code-playground, the Anthropic DevRel repository of Claude Code setups, skills and demos. Each entry's README is based on the template at `_template/README.md`. Under the entry's name come one or two sentences saying what the entry is and why it is being shared. Seven headings follow, in this order:

```markdown
## What this shows
## Demo
## How it was built
## Run it
## Notes / limitations
## Dependencies
## Third-party notices
```

"What this shows" is meant for the reader's takeaway, and the template asks authors to be specific about the capability, pattern or setup being demonstrated. The repository describes its contents as "here is what we did", not best-practice canon.